**Hex codes for Arctic Frost in theme-factory? Need all of them.**

There are four. Arctic Frost, a winter-inspired theme in the theme-factory skill of Anthropic's anthropics/skills GitHub repository, defines this palette:

- Ice Blue: `#d4e4f7`
- Steel Blue: `#4a6fa5`
- Silver: `#c0c0c0`
- Crisp White: `#fafafa`

Two of the colors are blues, and the other two are a silver and a white. Note that Crisp White is `#fafafa` exactly, so copy the value from the list above. The palette appears under the "Color Palette" heading of `skills/theme-factory/themes/arctic-frost.md`, where each color is also given a role such as backgrounds or accents.